# Ownership-verification markers in the MCP Registry

The MCP Registry stores metadata about Model Context Protocol (MCP) servers and does not host their artifacts. A package-based server therefore lives in a package registry such as npm, and its `server.json` file refers to it there. The package must contain an ownership-verification marker, a piece of text inside the package that states the server name. Which marker is required depends on the package type.

| Package type | Marker | Location |
| - | - | - |
| npm | `mcpName` property | `package.json` |
| PyPI | `mcp-name: <server-name>` line or HTML comment | Package README |
| NuGet | `mcp-name: <server-name>` line or HTML comment | Package README |

Other types, such as OCI and MCPB, have verification mechanisms specific to them.

For npm, the value of `mcpName` must equal the `name` property in `server.json`. A server named `io.github.my-username/weather` needs that same string as its `mcpName`. A PyPI or NuGet author puts the name in the README instead, either as a plain line or inside an HTML comment:

```text
mcp-name: io.github.my-username/weather
```

When publishing stops with "Registry validation failed for package", the remedy is to ensure that the package includes the marker that its type requires.

Apart from this verification step, the overall flow is identical across package types. The author creates `server.json`, for example with `mcp-publisher init`, authenticates, for example with `mcp-publisher login github`, and finishes with `mcp-publisher publish`. Since the Registry is still in preview, breaking changes or data resets may occur before general availability.